A pull request for a music-playlist agent adds a replay harness that strips the web search tool from each saved request, so that tests trigger no searches. The reviewer knows the agent runs on Claude Mythos 5.1, a model with preserved thinking, and blocks the change.

On the Claude API, each thinking block's `signature` records the system prompt, the set of `tools` and the earlier messages, and a replay must match them. Deleting a tool from the capture changes that set, so every request would become a `tool_set_changed` break created by the test itself.

`tool_choice` is outside the compared prefix, which makes it the safe control. Keep `tools` exactly as captured and set `tool_choice` to `none`, and no tool can be called, whether server-side or the harness's own. The probe script `drop_block_probe.py` already does this on every request that declares tools.